**`toolPolicy` and `installationPreference` when an MCP server moves into a plugin**

`toolPolicy` does not move with an MCP server that leaves Claude Desktop's `managedMcpServers` for a marketplace plugin, a move made so that the server runs on an SSH host. To keep the policy, set tool permissions for the plugin server. `installationPreference` set to `"required"` stops users from turning off the plugin in the app, but they can still turn it off in their own Claude Code settings.